The Academy enrollments of an organization are read with a GET request to /v1/organizations/academy/enrollments. Every enrollment is an `AcademyEnrollment`, and the listing is delivered as `SyncPageCursor[AcademyEnrollment]`. In the Anthropic Python SDK, the attribute chain runs from the client's `organization` namespace to `academy` and then to `enrollments`, ending in the method `client.organization.academy.enrollments.list`.

```python
client.organization.academy.enrollments.list(**params) -> SyncPageCursor[AcademyEnrollment]
```